HealthEx, the connector that gives Claude access to a user's health records, applies a privacy-first, minimum-necessary access model. Under that model, explicit, task-scoped consent governs all data access, and data is retrieved only when it is requested. Users keep control of the permissions they grant and can view, limit, or revoke them at any time. The connector is available to Claude Pro, Max, and Ultra users in the United States.